Protected Resource Metadata published by a Model Context Protocol (MCP) server has a `scopes_supported` field, and under SEP-2207 that field SHOULD NOT include `offline_access`. The scope, which clients use to explicitly request refresh tokens, is not resource-specific. It is a concern between the client and the Authorization Server, and clients look for it in the `scopes_supported` field of the Authorization Server metadata instead. SEP-2207 was created on 2026-02-04 and is Final, with the current MCP specification holding authority over requirements.